To survive dropped connections, a brewery's batch-planning tool tries to remember where the last feed stopped and patch its memory from there. The patches drift, and it sometimes reconnects to work that has already ended.

The reference Python loop for Claude Managed Agents trusts nothing from an earlier stream. Each time it connects, after opening the stream, it checks the session and then starts from a blank slate:

```python
if (await sessions.retrieve(session.id)).status == "terminated":
    break
seen.clear()
calls.clear()
states.clear()
done = False
async for event in sessions.events.list(session.id):
    track(event)
```

A `"terminated"` status ends the loop. Otherwise the seen event IDs, pending calls and per-call states are rebuilt by `track`, the event handler, from the full history. `sessions` is the async client's `beta.sessions`. A tool that was running when the process died runs again, so make tools safe to repeat.